**Claude 3.5 Sonnet as judge: substance over wording**

Claude 3.5 Sonnet served as the LLM judge, the model that grades generated answers against reference answers, in the recorded end-to-end evaluation of the Claude Cookbook's Retrieval Augmented Generation guide (published July 2, 2024, for older models). It graded substance rather than wording. An answer from Claude 3 Haiku could use other phrasing, arrange its points in another order or add detail, and it was still marked correct. Two conditions had to hold: the answer kept all critical information from the reference answer, and it contradicted none of it.